**Q: A colleague says that with Citations we aren't billed for the quoted text Claude returns. Is she right?**

She is. Anthropic's June 23, 2025 announcement says that users will not pay for output tokens that return the quoted text itself. Citations, the API feature that lets Claude reference passages from your source documents, uses Anthropic's standard token-based pricing model. There is one cost to plan for on the input side: the feature may use additional input tokens to process the documents. The exemption from output charges covers the quoted text specifically, while standard token-based pricing is the model for the feature overall.